One question stands between choosing a section's content and writing it: is anything important missing? Claude is told to put this to the user after they have picked from the brainstormed points, with their selections as the basis, and before any draft is produced. The step is named Gap Check, and it follows Curation and precedes Drafting in Stage 2, "Refinement & Structure", of the doc-coauthoring skill in Anthropic's anthropics/skills GitHub repository.